**Worked example: logging a HubSpot call and a follow-up task**

This example follows the HubSpot endpoint reference in the hubspot plugin of `anthropics/claude-tag-plugins`. Calls and tasks are *engagements* (activity records, along with emails, meetings and notes), and because engagements are CRM objects, the generic v3 object endpoints handle them.

**Step 1: create the call.** A call's key properties are `hs_call_title`, `hs_call_body`, `hs_call_duration`, `hs_call_direction`, `hs_call_status` and `hs_timestamp`. Duration is in milliseconds, so five minutes is 300000. The timestamp is required on create.

```
POST /crm/v3/objects/calls
{"properties": {
  "hs_call_title": "Renewal check-in",
  "hs_call_body": "Discussed renewal timing.",
  "hs_call_duration": 300000,
  "hs_timestamp": "2025-01-15T10:00:00Z"
}}
```

**Step 2: link it to the contact.** An engagement can be tied to a contact, company or deal by passing the `associations` array when it is created, or later through the v4 associations API. Step 1 sent no array, so v4 is used here. The built-in call → contact type ID is listed as 194.

```
PUT /crm/v4/objects/calls/{fromId}/associations/contacts/{toId}
[{"associationCategory": "HUBSPOT_DEFINED", "associationTypeId": 194}]
```

When in doubt, confirm the ID with `GET /crm/v4/associations/{from}/{to}/labels`, since a stale or misremembered ID silently links the wrong records.

**Step 3: create the task.** Tasks use `hs_task_subject`, `hs_task_body`, `hs_task_status`, `hs_task_priority`, `hs_task_type` and `hs_timestamp`. Status values include `NOT_STARTED` and `COMPLETED`.

```
POST /crm/v3/objects/tasks
{"properties": {
  "hs_task_subject": "Send renewal terms",
  "hs_task_status": "NOT_STARTED",
  "hs_timestamp": "2025-01-16T09:00:00Z"
}}
```

The task is linked the same way as the call; the listed task → contact type ID is 204.